**Delete chat: the request**

Delete chat is called as `DELETE https://api.anthropic.com/v1/compliance/apps/chats/{chat_id}` in the Compliance API for Claude Enterprise organizations, with a chat ID of the form `claude_chat_...`. The Compliance Access Key needs the `delete:compliance_user_data` scope, and the deletion is permanent.

```bash
curl --fail-with-body -sS -X DELETE \
  "https://api.anthropic.com/v1/compliance/apps/chats/claude_chat_01H5CWunD7RpVJ5bHa8RCkja" \
  -H "x-api-key: $ANTHROPIC_COMPLIANCE_ACCESS_KEY" \
  -H "anthropic-version: 2026-10-21"
```

The other delete endpoints use this same pattern, and only the URL changes.